**Seeing key points under the slide while presenting**

During an AI Fluency session for pK-12 educators, the presenter can keep each slide's key points and activity setup in view, directly beneath the slide itself. That content is the facilitator guide. To display it in the AI Fluency for pK-12 Train the Trainer deck on Claude Academy, the facilitator toggles on the speaker notes.